# Pausing a dynamic workflow at a claude.ai usage limit

A Claude Code dynamic workflow is a script that runs many subagents, so an agent may reach your claude.ai usage limit partway through a run. In an eligible session, Claude Code handles this by pausing the run instead of failing that agent. The agents that hit the limit wait, and no new agents start. Shortly after the reset, the waiting agents run again and the run carries on without any action from you. Pausing requires Claude Code v2.1.271 or later, or v2.1.319 or later in the Desktop Code tab. Earlier versions fail the affected agents. Eligibility also depends on sign-in and session type: the session needs a claude.ai subscription without usage-based billing, and only certain interactive terminal and local Code tab sessions qualify.

During the wait, the reset time appears in the run's progress line in the task panel and in the `/workflows` header. The Code tab displays `Paused at usage limit`, and the app has to stay open for the run to continue.

The setting behind the pause is `autoContinueAtUsageLimit`, which also lets the session itself wait for a reset. It must be on, and switching it off mid-wait ends the wait and fails the waiting agents. The Code tab adds the **Auto-continue when limits reset** checkbox on a session-limit card, checked by default. Unchecking it stops Code tab runs from pausing, unless managed settings set `autoContinueAtUsageLimit` to `true`.

Two bounds limit the waiting. The limit must reset within 24 hours, and a weekly limit can reset further out than that. A run also gets only two waits, so the third time it hits the limit the agent fails. To finish a run whose agents failed this way, ask Claude to relaunch the workflow once the limit has reset.